A `200` status does not prove that an Artifact download from Anthropic's Compliance API finished. The body can be cut off mid-stream by a time limit (a large ZIP over a slow connection, say) or by an error such as a compressed file that proves too large when decompressed. Where a single file comes without `Content-MD5`, an abort ahead of the last chunk is all the evidence there is, and it should count as a failure. This applies to `GET /v1/compliance/apps/code/artifacts/{artifact_id}/content`, Download Code Artifact Content.